The cost numbers for a Claude-powered grant-proposal drafting tool look too low, and the developer suspects that the model grading the drafts is going uncounted. In the `/claude-api hillclimb` workflow, which tunes an app through repeated eval rounds, a case's `cost_usd` is derived from its row in `results.jsonl`: `model` × `usage`, plus `judge_model` × `judge_usage` when those keys are present. Logging the two judge keys brings the grader into the total.

```json
{ "prompt_id": "case_17", "rep": 0,
  "model": "claude-opus-5-6",
  "usage": {"input_tokens": 1200, "output_tokens": 480} }
```

The value of `model` has to be recorded from the API response and not from the app's config. Since pricing follows the name on each row, taking it from the response means that swapping models cannot carry a stale rate into the cost. The runner itself computes no cost.